**We want our leadership team to sign off before an agent touches a big infrastructure change. Does the Claude Agent SDK have anything suited to that?**

Plan mode fits this need. With `permission_mode="plan"` set in `ClaudeAgentOptions` (Python), a Claude Agent SDK agent drafts a detailed plan and stops without executing it. That gives you a "plan → review → approve → execute" cycle.

Save the plan to a file, and that file becomes the review artifact your stakeholders read. Once they approve, send a new query with `continue_conversation=True` and without `permission_mode="plan"` to carry it out. The cycle suits high-stakes decisions such as major infrastructure changes or organizational restructuring. The Claude Cookbook chief of staff notebook applies it to restructuring a 25-person engineering team for an AI focus.